"Iterate" is Step 6 of the skill creation process in the skill-creator guide, which the plugin-dev plugin keeps in the anthropics/claude-plugins-official repository. A skill is a modular package of specialized knowledge, workflows and tools that extends Claude's capabilities. The step follows packaging (Step 5) and deals with the fact that users may request improvements after testing the skill. The guide notes that such requests often come right after the skill has been used, when users have fresh context of how it performed.